# Help desk questions after a Claude for Microsoft 365 deployment

These answers cover the Claude add-ins deployed with a custom manifest through Amazon Bedrock, Google Cloud Vertex AI, Microsoft Foundry, or an LLM gateway.

**We deployed yesterday and an assigned user can't find the add-in. Is it broken?**
Not necessarily. The add-in can need up to 72 hours to reach assigned users, and Excel, PowerPoint, Word, or Outlook may have to be restarted first.

**Where should the user look?**
On Windows, look under Home, Add-ins in Excel, PowerPoint, and Word. On Mac, the same apps list it under Tools, Add-ins. In Outlook, open an email and check the message ribbon.

**The add-in opens, but it has no configuration. Why?**
If the admin wrote per-user attributes, the Microsoft 365 Admin Center assignment has to be "Specific users/groups" and match the configured users exactly. Anyone assigned beyond that set gets no configuration.

**Messages fail in Outlook. What should the admin check?**
Check which models the connection offers. Claude for Outlook on third-party platforms works with Claude Opus 4.7 or later and Claude Sonnet 5 or later, and with no earlier generation. Failures can occur when no such model is offered under an ID that Outlook accepts.

**What tool diagnoses deployment problems?**
Most issues show up in custom manifest deployment: a missing add-in, old configuration after an update, or a sign-in that fails. This command diagnoses them:

```text
/claude-for-msft-365-install:debug
```

It can also sideload a manifest and validate it locally ahead of a tenant-wide upload.